**Q: New to MCP events here. Do I need to generate a UUID for each webhook subscription and save it so retries don't create duplicates?**

There's nothing to generate or persist. SEP-3415, the MCP Events Extension (created 2026-10-05, Final), identifies a webhook subscription by this tuple:

```
(principal, delivery.url, name, arguments)
```

That is your authenticated identity, the callback URL, the event type's name and the subscription arguments. Those four things are everything that semantically defines a subscription, so `events/subscribe` is naturally idempotent: repeating it with the same values refers to the same subscription.

The server derives an `id`, but it is only a routing handle and not a capability. Server-generated and client-generated `id` schemes were both considered, and both add state or entropy obligations that the tuple makes unnecessary.